Mei maintains an internal inventory app whose expected behavior is written up in a markdown document in the repository. After each change she has two questions: does the app work when it runs, and does the change still match what the document says?

Two approaches listed in Delba de Oliveira's July 22, 2026 Claude Code article fit those questions. The built-in `/verify` skill builds, runs and observes the changes in an application, so it answers the first. Spec validation answers the second. It is a skill that helps verify each change against a markdown spec in the repo and looks to fix violations.

Both are forms of verification loop, a cycle in which Claude checks its work and attempts to fix it. The article suggests understanding this built-in support before designing custom loops, so Mei can try `/verify` and spec validation first.